A school district is buying a lesson-planning tool on a contract that runs through November 2027. The vendor's engineer wants a Claude model that won't force a swap before the term ends.

Anthropic commits to an earliest retirement date for each model on the platforms that it operates:

- Claude Haiku 5.5: not sooner than October 7, 2027
- Claude Fable 5.2: not sooner than November 9, 2027
- Claude Opus 5.6 and Claude Sonnet 5.6: not sooner than December 21, 2027

Only Claude Opus 5.6 and Claude Sonnet 5.6 carry a commitment that reaches past the end of November 2027. The other two may last longer, since these dates are minimums, but the commitment stops earlier.

The dates don't extend to partner-operated platforms, which set their own. A vendor deploying through a partner has to check that partner's schedule.